**Server relay**

Server relay is the medium-complexity synchronization pattern in the Collaborative Apps guide of the Zoom plugin, a Claude plugin in Anthropic's knowledge-work-plugins repository. It runs over Socket.io or WebSocket, and the app's own backend acts as the source of truth for the state that meeting participants share. The guide lists polls, games and dashboards as the Zoom Apps it serves best.